**Our queue delivers messages at least once, so the worker that denies Claude Enterprise spend limit increase requests sometimes handles the same ID twice. Do I need a dedupe table?**

Not for denials. In the Spend Limits API, `POST /v1/organizations/spend_limit_increase_requests/{id}/deny` is idempotent on the `denied` status: a second call on a request that is already denied returns HTTP 200 with the existing resource, so a duplicate message does no harm.

The case your worker does have to handle is a request that has become `approved` in the meantime. The endpoint rejects that deny attempt, which is how automation tells a retry apart from a conflicting decision. The call needs an Enterprise Admin API key with the `write:spend_limits` scope, and it exists only for Claude Enterprise organizations.